An analyst at a furniture retailer faces a question that needs database queries, a forecast, a look at ad images and some outside research, and doing them one after another would be slow. Triple Whale's Deep Dive Agent Swarm, covered in Anthropic's case study (where Claude 3.7 Sonnet was the default agent model), handles tasks of this shape. It is a multi-agent orchestration system that splits a complex analytics task into parallel sub-agents. Claude synthesizes results from specialized tools, including TextToSQL, code interpreter, vision analysis, web search, MMM and forecasting. According to the case study, Claude also detects anomalies and refines its approach mid-analysis, switching analytical methods or recalibrating parameters to get the most from each tool, without human intervention.